**Audit questions before shipping an agent that compacts**

Before releasing a `claude-sonnet-5-5` agent that summarizes old history through the Claude API and resends recent thinking blocks, ask three questions. Has each summary made since the thinking appeared come from a model with preserved thinking? Do the retained messages pick up immediately where the summarized ones end, with no edits? Are `system` and `tools` the same throughout, apart from any unreferenced tool marked `defer_loading: true`? A single "no" breaks the guarantee. Together these are the conditions for kept thinking under compaction, a beta feature behind `compact-2026-09-04`.